**Comparison: Manual Vulnerability Management and Cogent's Claude-Based Agents**

The Cogent case study on claude.com contrasts common enterprise security practice with the platform that Cogent, a cybersecurity startup, built with Claude. The descriptions and figures here are the case study's.

| Aspect | Manual or traditional approach | Cogent with Claude |
|---|---|---|
| Basis for severity | The vulnerability itself, treated uniformly | Exploitability, business criticality, internet exposure and existing compensating controls |
| Output | A generic severity label | A ranked list reflecting actual business risk |
| Remediation cycle | Days or weeks | Minutes |
| Time critical vulnerabilities remain open | Baseline | Reduced by 97% |
| Noise requiring human review | Baseline | Reduced by 90% |

The manual approach is slow because of what follows discovery. Scanners can produce thousands of findings a day, and working out which ones matter, who owns each fix and what steps are needed requires staff to gather and synthesize data from scanners, endpoint detection tools, asset inventories, threat intelligence feeds and configuration databases. The results are often inconsistent, and high-severity vulnerabilities can stay open for days or weeks.

A large enterprise also typically faces millions of vulnerability-asset combinations at any given time. Traditional risk scoring assigns severity from the vulnerability rather than the environment it lives in, while Cogent's agents assess that environment. The case study says false positives drop as a result.

Reporting work also changed. More than 40 hours per month previously spent on manual reporting were reclaimed, a number that the case study states once per enterprise customer and once for individual analysts.